**Q: I figured reviewing what an agent did in Managed Agents means using a separate tool from our normal monitoring. Is that so?**

No, the record can go to the tools you already have. Claude Managed Agents keeps a record of every step an agent took, including the tool calls it made and what came back from them. That record exports over OpenTelemetry, so your team can send it to the monitoring tools it already uses and review agent activity alongside the rest of its systems. Anthropic lists this as one of four security principles for Managed Agents, under the heading "Every session leaves a full record," and says the principles apply whether Anthropic hosts everything, you host just the sandbox, or you host the whole service.